**Q: Am I right that solo lawyers skip the reserve and settlement-authority questions in litigation-legal and get something else in their place?**

You are. On the solo path of `/cold-start-interview`, the setup skill for the litigation-legal plugin in Anthropic's claude-for-legal repository, Section S2 is titled "Client expectations and economics". It replaces what the in-house path calls risk calibration, reserve methodology and the settlement authority ladder. The skill's reasoning is that solos don't run reserves and don't escalate to a GC (general counsel), and that the same decisions show up as client-facing economics. S2 therefore asks about fee structure, client updates, settlement posture with clients, case-value or exposure thinking, and whom the lawyer calls for a second opinion.